A backend developer at a logistics firm is sketching an internal admin tool. It must read and change the Claude Code settings that her company hands down to its engineers, and she wants a map of the API before writing anything.

The Claude API has beta organization endpoints for Claude Code managed settings. All of them sit under one prefix, `/v1/organizations/claude_code/managed_settings/`, and they cover three resources:

- `configuration` holds the organization's managed settings mode and its RBAC Group order. It accepts GET and POST.
- `rbac_groups` holds the settings of individual RBAC Groups, which are groups that members of the organization belong to. It has list, get, set and delete operations.
- `rbac_group_default` holds the default settings. In `rbac_groups` mode, members who belong to no group in `rbac_group_order` receive them. It accepts GET and POST.

Her tool can therefore be organized as three modules that share one base path.